**`items` of `anthropic_beta_vault_credentials`**

`items` is the read-only list in which the `anthropic_beta_vault_credentials` data source of the public beta Anthropic Terraform provider returns a vault's credentials. Each entry has eight attributes. `id` is the credential's unique ID (`vcrd_...`), `display_name` is a human-readable name, and `vault_id` identifies the owning vault. `metadata` is a Map of String of arbitrary key-value pairs, and `auth` is the authentication configuration. `created_at` and `updated_at` are RFC 3339 timestamps, while `archived_at` says when the credential was archived and is null if it was not.

```hcl
output "credential_ids" {
  value = data.anthropic_beta_vault_credentials.example.items[*].id
}
```